**Turquoise plugin for Claude: which tools?**

There are six, according to the plugin's Claude Marketplace listing. Turquoise connects Claude to Turquoise Health's proprietary healthcare pricing data, and these are the tools it provides:

- `explore_knowledge_graph`
- `analyze_medical_rates`
- `analyze_drug_rates`
- `analyze_professional_rates`
- `analyze_lab_rates`
- `analyze_devices_rates`

Five of the names begin with `analyze_` and end with `_rates`, covering medical, drug, professional, lab and devices rates. The remaining one, `explore_knowledge_graph`, is the only tool whose name does not refer to rates. Note the exact spelling of the last tool: it uses the plural "devices", while the drug and lab tools use singular words.